`session.status_idle` with `stop_reason` `end_turn` is the second half of the completion check for workflow work in Claude Managed Agents (beta). A workflow run is the execution of a program that an agent writes to run many agents. The first half of the check is that every run you have seen created has sent `workflow_run.status_ended`. The idle counts only when it arrives after those events and when your own request, such as an interrupt, did not cause it. An idle event alone does not show that the work is done.